A developer at a furniture retailer tries Claude Fable 5.2 for product descriptions. Every call to the Claude API fails with a 400, even a one-line greeting. He strips the request down to the required fields and still gets the error.

The payload is not the problem here. When an organization is set to zero data retention (ZDR), or to retention below 30 days, certain models return a 400 on every request. They are Claude Opus 5.6 (unless the organization is authorized), Claude Fable 5/5.1/5.2 and Claude Mythos 5/5.1/5.2.

Two paths are open. He can switch to a model without the retention requirement, such as `claude-opus-5-5`, by changing the `model` value. Or the organization can choose to turn retention on. If the retailer's setting is to stay as it is, changing the model is the fix.